**Q: Our code lives on Azure DevOps, though one team still uses Bitbucket. I believe Qodo Skills handles both. Is that so?**

It does. The Qodo Skills plugin supports four platforms: GitHub, GitLab, Bitbucket, and Azure DevOps, so both of yours are on the list. The plugin connects Claude Code to the Qodo platform and includes two core skills. One is `get-qodo-rules`, which fetches a team's coding standards from the Qodo API. The other is `qodo-pr-resolver`, which pulls Qodo review comments from open pull requests so that you can fix them. Teams working on GitHub or GitLab are covered by the same plugin.